**Compiler can't find `FileDownloadParams`. I already have `using Anthropic;` at the top. What am I missing?**

You need a second directive: `using Anthropic.Models.Files;`. In the Anthropic C# SDK, a file download needs that import in addition to `using Anthropic;`, which you use for `AnthropicClient`. Once it's there, create a `FileDownloadParams`, identify the file through its `FileID` property (both letters of "ID" are capitals), and hand the object to `client.Files.Download`:

```csharp
using Anthropic;
using Anthropic.Models.Files;

AnthropicClient client = new();

FileDownloadParams parameters = new() { FileID = "file_011CNha8iCJcU1wXNR6q4V8w" };
using var response = await client.Files.Download(parameters);
```

Swap in the ID of the file that you want from the Claude API. The awaited result is an `HttpResponse`, which is the type that the SDK uses for binary content such as non-JSON data.